A university lab technician works on a shared machine running Node 18 and worries that a project generator will pull in a build tool release that his setup cannot run. He wants to scaffold a complex claude.ai artifact with Anthropic's web-artifacts-builder skill. The project created by its `scripts/init-artifact.sh` script is compatible with Node 18 and later. The skill explains how: the script auto-detects and pins the version of Vite, the tool through which the React and TypeScript project is set up. He does not choose a Vite version himself; he runs the usual commands:

```bash
bash scripts/init-artifact.sh <project-name>
cd <project-name>
```

The stated compatibility of web-artifacts-builder starts at Node 18, so his machine falls within the supported range.